Reading his logs, backend developer Callum thinks he has found a bug. He posted to `/sessions/demo-1/messages`, yet the streamed messages show `"session_id": "77597263-a169-4236-b3d4-8ec14f90fd2b"` instead of `demo-1`.

This is expected with the hybrid server in the Claude Cookbook notebook "Hosting your agent". The Python Claude Agent SDK generates its own session IDs, and a caller can't choose them. The `session_id` inside streamed SDK messages is that generated UUID, while `demo-1` is only the ID in the caller's path. The file `hosting/server.py` keeps a small map between the two: it learns the SDK's ID from the first turn's ResultMessage and passes it to `resume=` on follow-ups. The map is persisted next to the transcripts under `/data`.

The UUID stays the same across follow-ups and across a container restart. Callum keeps sending requests to `demo-1` and leaves the translation to the server.